# Design note: the contract between orchestrator and worker prompts

A Managed Agents orchestrator (beta `managed-agents-2026-04-01`, Python SDK) cannot see its workers' system prompts, and the server does not keep the two in agreement. The Claude Cookbook's web-research team, with `claude-fable-5-1` planning and `claude-sonnet-5-5` reading by default, shows a matching pair.

**Wiring.** The orchestrator is created by `client.beta.agents.create` without `tools` and with this argument, where `worker` is its single predefined subagent:

```python
multiagent={
    "type": "multiagent_20261001",
    "subagents": {
        "type": "enabled",
        "inline_agents": {"type": "disabled"},
        "predefined_agents": [{"type": "agent", "id": worker.id}],
    },
    "workflows": {"type": "disabled"},
}
```

**What the worker promises.** It takes one focused sub-question, tries several query phrasings and cross-checks sources. Its report gives the answer with URLs and quotes as evidence and names whatever stays uncertain. It always ends by calling `send_to_parent`.

**What the orchestrator does with that.** After breaking the question apart, it delegates each piece with `create_agent` and runs independent pieces in parallel. An insufficient report prompts a follow-up through `send_to_agent`. A rate limit or timeout returned in place of findings sends the same sub-question to a fresh worker. Conclusions wait until all workers have reported.

**Observing the exchange.** With `session` running the orchestrator, open the event stream and branch on `ev.type`:

```python
BETAS = ["managed-agents-2026-04-01"]
final_answer = ""
with client.beta.sessions.events.stream(session.id, betas=BETAS) as stream:
    for ev in stream:
        match ev.type:
            case "session.thread_created":
                print(ev.agent_name, ev.session_thread_id)
            case "agent.thread_message_sent":
                print("to", ev.to_agent_name)
            case "agent.thread_message_received":
                print("from", ev.from_agent_name)
            case "agent.message":
                text = "".join(b.text for b in ev.content or [] if b.type == "text")
                if text.strip():
                    final_answer = text.strip()
            case "session.status_idle":
                break
```

Each event type carries its own name field: `agent_name` on a spawn, `to_agent_name` on a delegation and `from_agent_name` on a report. The most recent `agent.message` text is kept as the final answer.